The `tests/` directory of Anthropic's Computer Use Demo quickstart, in `anthropics/claude-quickstarts`, is where contributors add tests for new functionality. New tests follow the existing patterns, with examples in `tests/tools/`, and use pytest fixtures where appropriate. Tests must pass in async mode, which is configured in `pyproject.toml`. They are run with a single command:

```bash
pytest
```